"Thinking types by model", a reference within Claude Platform's Thinking configuration, names the models that have an effort limit on turning off thinking. The limit has two parts on the Messages API. Those models turn off thinking only at `high` effort or lower, and effort can't change partway through a conversation on them. Claude Opus 5, Claude Haiku 5.5 and Claude Sonnet 5.5 carry the `high`-or-lower condition.